A contractor is testing a Terraform module against a large company's Slack workspace. For a quick look at the shape of the data he needs only a handful of the channels where Claude is set up, while the finished module should read all of them.

The `anthropic_beta_claude_tag_slack_channels` data source in the Anthropic Terraform provider has an optional Number argument, `max_items`, which is the maximum number of items to fetch.

```hcl
data "anthropic_beta_claude_tag_slack_channels" "sample" {
  slack_workspace_id = "T0123ABCD"
  max_items          = 5
}
```

This block fetches at most five Claude Tag channels into the read-only `items` list. To fetch every channel, the contractor can remove `max_items` or set it to 0. An unset value and a value of 0 mean the same thing: all items are fetched, and 0 does not mean that none are.